**Q: Exact commands to build and push the Claude apps gateway image for the AWS Terraform deploy?**

A: Run these from `examples/gateway/aws/terraform` in anthropics/claude-code, once the ECR repository exists. Log in by piping `aws ecr get-login-password` into `docker login`, then build and push to the `claude-gateway` repository:

```bash
aws ecr get-login-password --region us-east-1 \
 | docker login --username AWS --password-stdin <account-id>.dkr.ecr.us-east-1.amazonaws.com
docker build --platform=linux/amd64 --provenance=false \
  -f ../Dockerfile --build-arg CLAUDE_BINARY=claude --build-arg GATEWAY_CONFIG=gateway.yaml \
  -t <account-id>.dkr.ecr.us-east-1.amazonaws.com/claude-gateway:<version> ..
docker push <account-id>.dkr.ecr.us-east-1.amazonaws.com/claude-gateway:<version>
```

The trailing `..` makes the `aws/` directory the build context. That matters because the Dockerfile's COPY sources are relative to the context: `claude`, `gateway.yaml` and `rds-global-bundle.pem` all need to be in `aws/`.